Budget tracking and cost analysis for Claude Code rely on knowing what each session costs in US dollars, and telemetry supplies that figure as `claude_code.cost.usage`. Understanding usage patterns and optimizing spending call for a breakdown of consumed tokens into input, output and cache types, which telemetry supplies as `claude_code.token.usage`. The Claude Code ROI guide in the anthropics/claude-code-monitoring-guide repository lists both among its additional available metrics.